**Q: freeze-shas and sha-exempt in bump-plugin-shas are basically two names for "skip this plugin," right?**

Both cause a skip, but they apply to different kinds of entry. In the `bump-plugin-shas` action from anthropics/claude-plugins-community, `freeze-shas` lists pinned plugins to hold at their current `source.sha`. The README's example is a security freeze pending an upstream fix-forward. The hold lasts until you remove the name, at which point bumping resumes. `sha-exempt` lists plugins that are deliberately unpinned, so that the nightly run does not re-pin them. The distinction is that a frozen entry keeps its SHA while an exempt entry has none.